**What will I see when launch-watcher from the claude-for-legal Product Counsel Plugin finishes a run?**

You get a digest headed "Launch radar" with the date, split into three groups. "Likely needs review" lists individual tickets with title, ship date and reason: a matched pattern from your risk calibration table, an AI component needing governance triage, or a privacy keyword noted as "PIA likely required". "Already reviewed (FYI)" gives a count of tickets in the window with legal sign-off. "On the calendar but looks fine" gives a count of UI, infra or copy changes with no legal trigger. When nothing needs review, the agent sends a short all-clear.